Lena is a product manager at an online ticket seller with no writer on staff. When a card payment fails, customers see wording that an engineer typed in a hurry, and she needs something better.

Anthropic's Design plugin (in anthropics/knowledge-work-plugins) offers `/ux-copy`, a command that writes or reviews UX copy such as microcopy, error messages, empty states and onboarding flows. She adds her request after the command:

```
/ux-copy error messages for payment flow
```

The result is context-appropriate copy with tone guidance, alternatives and localization notes. Describing the context is all that the command needs in standalone use. If Lena's company connects a knowledge base, such as Notion, the command can also draw on brand voice guidelines.